**Making sure a follow-up reaches the right thread**

A follow-up posted in a Claude Code project conversation arrives at a particular thread only if Claude matches it to that thread, because Claude routes the conversation's messages. When you need a correction delivered to one specific thread (the session handling one task), skip that routing. Click the thread in the conversation or in the **Threads** tab and write in the thread's own message box, which delivers directly to it. This applies to Projects, in public beta on Pro, Max, Ultra, Team, and Enterprise plans.